**Q: How is anthropics/claude-cookbooks laid out? I'm hunting for the RAG and vision examples.**

RAG sits in `capabilities/`, and vision and image processing are in `multimodal/`. The Claude Cookbooks CLAUDE.md file gives this project structure:

```
capabilities/      # Core Claude capabilities (RAG, classification, etc.)
evals/             # Model evaluation patterns and benchmarks
skills/            # Advanced skill-based notebooks
tool_use/          # Tool use and integration patterns
multimodal/        # Vision and image processing
misc/              # Batch processing, caching, utilities
third_party/       # Pinecone, Voyage, LlamaIndex integrations
extended_thinking/ # Extended reasoning patterns
scripts/           # Validation scripts
.claude/           # Claude Code commands and skills
```

A few locations are less obvious from their names. Batch processing and caching live in `misc/`, while the Pinecone, Voyage and LlamaIndex integrations are grouped under `third_party/`. The last two directories hold tooling: validation scripts in `scripts/`, and Claude Code commands and skills in `.claude/`.